At https://platform.claude.com/messages/logs, the Claude Console's **Logs** page lets you open a Claude API request and read its end-customer ID under **User profile**, provided the request carried one. Coverage is limited to Messages API requests from the last 30 days. Batch, Claude Code, Claude Agent SDK and Claude Managed Agents requests aren't listed there.